**Our gateway stamps `cache-diagnosis-2026-04-07` on all Claude API traffic, so every message gets a fingerprint I can refer back to, correct?**

That stopped being true on September 9, 2026. From that date, cache diagnostics stored a request's fingerprint only when the request included the `diagnostics` object. A request carrying nothing but the beta header was still accepted, which makes the gap easy to miss. It surfaces one step later: a turn that points `previous_message_id` at such a request reports `previous_message_not_found`.

Put `diagnostics` in the body of every turn. The first turn has no earlier message to name, so send:

```json
"diagnostics": {"previous_message_id": null}
```